Seeing the latest orders is one of the things a Squarespace seller can do from inside Claude. Two tools carry the word order in their names: `squarespace_query_orders` and `squarespace_get_order`. Both are found in the tool list of the Squarespace plugin, which is published in the Claude marketplace at claude.com/marketplace/plugins/squarespace and also covers domains, products and customer contacts.